**Who cleans up after a Managed Agents session?**

*New here. When I start a session to run a task with my agent, is the conversation thrown away by the platform, or is tidying up my job?*

It's your job. In Claude Managed Agents (beta), a session is a stateful resource, so its transcript persists until you delete it. Plan for that deletion yourself if you don't want old transcripts kept.

The retention status of the feature points the same way: Managed Agents is not eligible for zero data retention (ZDR). There is one exception to that ineligibility, which is self-hosted Managed Agents under Legacy ZDR. Both parts of that condition matter, the self-hosting and the Legacy ZDR.